**Q: So I wrapped my diagnostics subagent as a tool the way Anthropic's single-agent-loop-kit suggests, and my eval score dropped. Before I spend hours on this, what tends to go wrong?**

Step 4 of the kit's skill names three usual causes of a worse score after a subagent becomes a tool:

1. The tool description does not say when to call it.
2. A required fact was left out of the call.
3. The main agent repeats the subagent's result without its caveats.

The skill says to read the traces first. Earlier parts of step 4 address the same points: the description should say when to use the tool, facts the subagent cannot work without (a serial number, an order id) should be required parameters, and you should count the caveats in the result and in the reply.